`CMA_STORE__EVENT_POLL_INTERVAL`, or `store.event_poll_interval` in the file, has a default of `25ms` and applies only with `store.backend: postgres`. At this interval, each self-hosted Claude Managed Agents server asks the database for the latest events in the sessions that its clients are streaming. The interval therefore also describes cross-server delay: an event that another server recorded waits at most about this long before it reaches the stream.

```yaml
store:
  event_poll_interval: 25ms
```